**Worked Example: A Nonlinear Literature Question**

This hypothetical case illustrates the reasoning behind FutureHouse's Claude-powered research agents. Suppose a graduate student wants to know whether two genes interact. Anthropic's FutureHouse case study describes what the literature bottleneck costs in situations like this: students postpone research for months-long reviews, drug development teams unknowingly duplicate failed approaches, and cross-disciplinary breakthroughs stay undiscovered.

A linear workflow would run its steps once, in order. FutureHouse's Skarlinski argued that problems involving literature or many data sources are nonlinear and "fundamentally agentic," and described a loop that applies to the student's question as follows.

1. The agent forms a subhypothesis, a smaller claim that would help answer the main question, such as the idea that both genes take part in the same molecular mechanism.
2. It looks at the quality of the information that its search turns up.
3. It evaluates that information and, if needed, runs a different search.

The evidence may still fall short after these steps. Skarlinski called Claude "a very discerning model," without naming a version in that remark, and said that when evidence is insufficient it clearly indicates this rather than hallucinating an answer. Skarlinski considers that behavior crucial when explaining molecular mechanisms or gene interactions, which is the kind of question the student has asked.

FutureHouse measured the value of this loop in controlled studies. Removing the agentic step "statistically significantly decreases the output accuracy of questions" when compared with the full agent system.